`work_secret=`, `workSecret` and `WorkSecret` are the Python, TypeScript and Go spellings of the option for passing the work-item `secret` explicitly in Claude Managed Agents self-hosted sandboxes. That secret is the per-session credential Anthropic issues on a claimed work item. An in-process worker takes it from the work item unaided. The sandbox-per-session pattern, with a separate sandbox for every session, requires action from you: either forward `ANTHROPIC_WORK_SECRET` into that session's sandbox or use the explicit option. Never let the value land in an image, a shared volume or a log.